# The Core Modules of the computer-use-best-practices Quickstart

The `computer-use-best-practices` project in Anthropic's `anthropics/claude-quickstarts` GitHub repository is a macOS-only reference implementation of Claude computer use. It is meant to be read and modified rather than imported as a library, and its README advises running it inside a disposable macOS virtual machine because the agent controls the mouse, keyboard and screen with no safeguards.

Configuration sits at the top level. The file `constants.py` holds the `Config` dataclass, the `cfg` instance of it, the prompts and derived sets. Beside it, `config.example.toml` is a template for `CU_CONFIG` overrides.

Execution begins in `computer_use/__main__.py`, the command-line entrypoint, which also contains `build_tools()` and `build_system_prompt()`. The streaming sampling loop lives in `computer_use/loop.py`, along with retry and the wiring for two server-side features: the experimental advisor tool, which lets the executing model consult a more capable model, and compaction, which condenses a long conversation into a summary.

Two modules deal with screenshots. `computer_use/image.py` supplies `target_image_size`, JPEG encoding and a size sanity check. `computer_use/formatters.py` performs cache-aware screenshot pruning, meaning it replaces older screenshots with placeholders, and it implements both the interval and the simple strategy.

A further pair of modules reports on a run. What appears in the terminal, namely turn headers, deltas, usage and banners, comes from `computer_use/render.py`. What is kept on disk, namely the transcript, the images and a scratch directory for each run, is the job of `computer_use/trajectory.py`.